Twenty also-ran setups sit in the spreadsheet of a developer speeding up a chess game commentary tool on the Claude API, each tested a single time. Repeating them all twice more would drain the measuring budget. That spending isn't required. In a measured latency search, where many speed changes are weighed on an eval, the three-full-pass standard applies to the two chosen results and to the baseline, which is the current setup. Any other configuration (a particular mix of model, effort and thinking) may stay at one pass, a pass being an interleaved run over the same tasks with the baseline included. One condition applies: those single-pass numbers are marked indicative, so a reader of the commentary tool's report can tell them from the figures backed by three passes.